# Worked example: layering the switches for Claude Code's screen reader mode

Three switches control screen reader mode, Claude Code's plain-text interface for screen readers. When they are combined, the `--ax-screen-reader` flag wins over the `CLAUDE_AX_SCREEN_READER` environment variable, and the variable wins over the `axScreenReader` setting.

Suppose Marco has this in his user settings file:

```json
{
  "axScreenReader": true
}
```

**Step 1.** He starts Claude Code with no flag and no variable. The setting decides, and the mode is on.

**Step 2.** A colleague wants the visual interface for some work in one Bash shell, so Marco runs:

```bash
export CLAUDE_AX_SCREEN_READER=0
```

Sessions from that shell now start with the mode off. A value of `0` keeps it off even though the setting is still `true`.

**Step 3.** Marco needs one session back in that same shell:

```bash
claude --ax-screen-reader
```

The flag outranks the variable, so the mode is on, for that session only.

**Step 4.** To turn the mode off in general, Marco reverses whatever enabled it. That means launching without the flag, unsetting the variable if it was `1`, or changing `axScreenReader` to `false` in his user settings file.

The `false` value has a second use. Someone who doesn't use a screen reader may see `Screen reader mode is off: project settings can't turn it on` at startup. The line needs no action, but `"axScreenReader": false` in the user settings file stops it. Removing the `axScreenReader` key and the `CLAUDE_AX_SCREEN_READER` variable from the project's settings files stops it too.